**Bucket, key and linked workspace: the parts of customer-held EFS setup**

A platform whose customer will hold its own storage under Enterprise Frontier Safeguards (EFS) has three pieces to prepare on Claude Platform. One is the customer's bucket, another is the customer's key, and the third is the linked workspace, meaning a workspace bound to a single customer's user profile. Where a key is in use, the workspace must receive no traffic, test requests included, before that key has been attached. The Claude Platform guide that handles these three pieces together is titled "Set up a customer's own bucket and key."